**Q: If I query Claude's Compliance API for a Claude Code or Cowork session, what form does the result take? Do prompts and tool use arrive separately?**

They arrive together. The session endpoints that Anthropic announced on August 11, 2026 return one consolidated, server-hosted transcript for each Claude Cowork session and each Claude Code session. Prompts, responses, and tool activity all come back in a single session record. That record holds two kinds of data: session content, which is what was said and done in the session, and session metadata, such as IDs and timestamps. Teams reach these endpoints through the same Compliance API interface they use for Claude chats.